File creation, multi-step research, and sub-agent coordination remain available when an organization routes the Claude Desktop app through its own inference provider. Both the Claude and Code tabs are part of the app in that setup, and chats and longer tasks come together in a single experience named Unified Claude. The deployment mode that pairs this full desktop experience with a provider-handled inference and billing path is Claude Desktop on third-party (3P).